**Knowing which edition of a Skill is the newest**

Leo writes release tooling for a podcast network. He keeps a spreadsheet noting which edition of the show-notes instructions is current on Claude's side, and his script has a branch for the case where no edition exists yet.

A field in the Claude API covers both concerns. A Skill object, such as the one returned when `POST /v1/skills` creates a Skill from uploaded files, includes `latest_version_id`. It holds the ID of the newest Skill Version, and that version is what references to `latest` resolve to. The field is always set, because a Skill holds at least one version. Leo records `latest_version_id` from the response instead of typing it into the spreadsheet, and he removes the empty-value branch, since even a freshly created Skill has a version.